`CLAUDE_CODE_EVEN_MORE_DANGEROUSLY_SKIP_PERMISSIONS` is a Claude Code environment variable, supported in v2.1.311 or later. Start Claude Code with it set to `1`, and Bash `rm` and `rmdir` commands aimed at critical paths (targets such as your working directory itself) run with no prompt in `bypassPermissions` mode, the permission mode that runs everything without asking apart from a few exceptions. Setting it costs you a safety prompt for destructive deletes: `rm -rf ~` can execute without asking you. Use it only in an isolated environment whose contents you can afford to lose.